Once a root cause is declared with confidence, people stop searching. If it was wrong, the fix targets the wrong mechanism and does not work, and the defect returns after the CAPA, the corrective and preventive action record, has already been closed. This sequence is the reason the root-cause-capa skill in the Claude for Manufacturing plugin prefers a ranked list to a confident wrong answer. Its reference on candidates and the 8D ranks that kind of recurrence as the most serious finding there is in the vocabulary.